**When is the agent in Anthropic's email-agent demo supposed to hand a job to its search specialist?**

The search specialist is the inbox-searcher subagent, and the demo's guide, email-agent/agent/CLAUDE.MD in anthropics/claude-agent-sdk-demos, names five situations for using it. The first is a user asking to find specific emails or types of emails. The second is a complex search with multiple criteria, and the third is a need to discover emails through progressive refinement. Looking for emails related to a topic, sender, date range or content is the fourth. The last is a need for a comprehensive search across the entire email history.